Snowflake CoCo, Snowflake CoWork and Cortex Agents are the three Snowflake products that Claude powers, according to Snowflake's listing on the Claude Marketplace. The listing says that together they give every role AI tools purpose-built for governed enterprise data. It also states that everything runs in Snowflake, the place where the data, the context and the security policies already live.